Picture a team whose agent has finished several sessions without any memory store, and who now want Claude to pull insights from those transcripts. A dream in Claude Managed Agents (research preview on the Claude API) works from a pre-existing store as well as sessions, so one preparatory step is needed. The team creates a memory store with nothing in it and supplies it as the dream's `memory_store` input.